**I recall that Compose setup always wants a token. I'm correcting a tunnel domain and nobody issued me one, so what do I type at the prompt?**

Nothing, because a token isn't always needed. During a domain or ID correction on a Docker Compose Claude Enterprise MCP tunnel with a setup-issued server certificate, you run setup right after removing the stored domain. Without a setup token for the correct tunnel, run only:

```bash
docker compose run --rm -T setup
```

If you do hold one, use this form from the deployment directory. It prompts for the token and passes it in the `API_TOKEN` environment variable:

```bash
(
  printf 'Setup token: '; read -rs API_TOKEN; echo
  export API_TOKEN
  docker compose run --rm -T -e API_TOKEN setup </dev/null
)
```

The log of that run ends with `init completed successfully`.